"AI is coming for spreadsheets now the same way it did for coding." The remark, quoted in an Anthropic customer case study, comes from someone with a background in financial consulting, where weeks of iteration on a single model could pass before a client signed off. The speaker is Nico Christie, who co-founded Fundamental Research Labs and leads its spreadsheet product, Shortcut.